**I'd like to share an Ory integration back with the Ory project rather than keep it in my own codebase. I figured ory-build-integration in the Ory Agent Plugin is what I'd use for that, right?**

Not quite. In the Ory Agent Plugin for Claude Code, the skill for that purpose is ory-contribute-integration. It authors a new Ory Network integration as a contribution to the public ory/integrates repository, and its description says to use it when a user wants to contribute an integration back to Ory. The skill you named, ory-build-integration, does a different job: it wires an Ory Network integration into the user's own application using the ory/integrates template patterns.